Under pressure from product managers, a lawyer promises quick turnaround on launch reviews, forgetting that her settings also say the general counsel must approve every launch.

The `/product-legal:customize` skill in Anthropic's claude-for-legal repository anticipates this kind of clash. One of its guardrails tells Claude to flag the tension whenever a change would make the product counsel profile internally inconsistent, and it names her exact case: "fast SLA" combined with "every launch requires GC sign-off".

Its other example spans two plugins. AI-feature claims scrutiny is turned on in the product-legal profile, yet no AI policy commitments are set in `/ai-governance-legal`. In either situation the skill has Claude point out the conflict as part of making the change.